For consistent Python formatting in Claude Code, the claude-automation-recommender skill (claude-code-setup plugin) proposes a PostToolUse hook, an automatically run command, and picks the tool from the project's files. A project with `.black`, `setup.cfg` or black/isort in `pyproject.toml` gets a formatting hook based on Black/isort. A project with a `[tool.ruff]` table in `pyproject.toml`, or a `ruff.toml` file, gets a combined lint-and-format hook based on Ruff, whose stated value is fast, comprehensive Python linting.